**Decision guide: whether to use Rivet to orchestrate Zoom events and API calls**

The Zoom plugin for Claude, a partner-built plugin in the anthropics/knowledge-work-plugins GitHub repository, has a use-case guide named "Rivet Event-Driven API Orchestrator" for Node.js backends built with Rivet. Three questions, drawn from its advice on when to use the pattern, help settle whether a project fits.

- **Does one service have to react to events and also call APIs?** The guide recommends the pattern when event-driven workflows and API calls are both needed in the same service.
- **Is hand-written plumbing something to cut down?** The pattern is recommended for developers who want less custom OAuth and webhook boilerplate.
- **Does the project span several parts of Zoom?** The guide also recommends it for composing multiple Zoom surfaces: Team Chat, Meetings, Users, Phone and the Video SDK API.

A project that fits has a skill chain to follow, meaning the list of the plugin's skills that the guide attaches to this use case. The chain has four entries: rivet-sdk, oauth, rest-api and team-chat.

The decision also carries four key risks that the guide identifies. Endpoint ports can be mapped incorrectly per module. The OAuth redirect or state can be mismatched. The scopes, which are the permissions granted to the app, can fail to match the endpoint calls being made. Event payloads can drift across versions. Reducing OAuth boilerplate does not remove OAuth from the risk list, since redirect/state mismatch and scope mismatch are two of the four items.